# Design note: what users see when browsing a Claude Code marketplace

**Context.** Our Claude Code marketplace lists some plugins kept in its own repository and some kept in other repositories. We want every listing to be informative before anyone installs.

**How listings are filled.** Seven display fields appear in plugin listings and details, both before and after install: `displayName`, `description`, `author`, `homepage`, `repository`, `license`, and `keywords`. They can be set on the plugin's entry in `marketplace.json` or in the plugin's own manifest, `plugin.json`. The entry wins field by field: whatever it sets is displayed even if `plugin.json` differs, and `plugin.json` supplies the fields it leaves unset.

**The constraint.** That fallback needs a readable `plugin.json`. Before install, Claude Code can read the file only for entries with a relative-path source, since those plugin files sit inside the marketplace. With any other source type, users see nothing but the entry's own fields until they install.

**Decision.**

- Plugins in a subdirectory of the marketplace repository use a relative path and can leave display fields to `plugin.json`. The path resolves from the marketplace root, the directory containing `.claude-plugin/`. It must begin with `./` unless it is a bare name under `metadata.pluginRoot`, and `"."` alone means the root.
- Plugins in a subdirectory of another repository use `git-subdir` and set display fields on the entry.

```json
[
  { "name": "formatter", "source": "./plugins/formatter" },
  {
    "name": "linter",
    "source": { "source": "git-subdir", "url": "https://gitlab.example.com/team/tools.git", "path": "plugins/linter" },
    "description": "Lints team repositories"
  }
]
```

**Cost.** The entry's description keeps showing after install, so we must update it when the plugin changes.